**Q: What exactly must be true before the Claude Console lists my connector with a Test sign-in button?**

Both the listing and your account have to qualify for this beta feature.

The listing must be published and **Verified**, have no more than one server address, and have **Authentication requirement** set to **Always required**. The connector also shouldn't display a form in Claude before it connects.

Your Claude account needs two roles at once: Admin in the Console organization, and a role that manages the listing in the claude.ai organization that owns it. On a Team or Enterprise plan, use an Owner or Primary owner. The claude.ai Admin role can't manage listings, and a custom role might not work.